`forceLoginGatewayUrl` in managed settings makes a machine's Claude Code sessions Claude apps gateway sessions from startup, as of version 2.1.265. This matches `forceLoginMethod: "gateway"`, and a leftover claude.ai login or API key is not used. The earlier 2.1.261 release had changed machines whose managed settings pin `forceLoginMethod: "gateway"` to ignore a leftover API key or claude.ai login and ask for `/login`. That 2.1.261 change left Bedrock, Vertex AI and Foundry sessions unaffected.